An independent developer maintains an MCP server for a scheduling app. Customers have asked whether their agents can sign in with per-agent credentials, and a friend who builds an agent platform wants to offer the same thing from the other side. Both ask where to begin.

The standard they need is Workload Authorization Grant (WAG), built on OAuth, which gives each agent its own short-lived credential. Anthropic's December 8, 2026 announcement gives the MCP server developer two routes. He can learn how to accept WAGs from Claude Managed Agents, or he can add support for any agent platform using the protocol extension. His friend's path is different: anyone adopting WAG in an agent platform or other tool can read the specification and follow its development on GitHub.